The organization-wide chat list, sorted with `order_by=updated_at`, is the recommended way to export Claude Enterprise chats through the Compliance API and keep the export current. List chats (`GET /v1/compliance/apps/chats`) defaults to this scope: leaving off `user_ids[]` includes every chat that the key covers. A single paginated loop then collects new chats, chats with new messages, and chats deleted in claude.ai for every user, with no need to enumerate users first.